"Gap detection is a starting point for discovery or a motion; it is not a conclusion about the merits." That sentence belongs to a notice that Claude must put, neither dropped nor softened, at the head of each chart produced in Anthropic's litigation-legal plugin. Readers are also told that each mapping is only a lead until the attorney checks it against the underlying material. The chart is labeled a draft for attorney analysis and verification, and not a legal opinion, opening statement, MSJ (summary judgment motion) brief or filed contention. The requirement comes from the `/claim-chart` skill.